**Q: We've had Claude Tag in our Slack for a bit, and now I'm supposed to help the rest of the company use it well. What should I focus on?**

Working with Claude Tag across an organization comes down to three areas. The first is setting up where it has context. The second is writing a task that goes well when someone hands it over. The third is moving from one-off requests to work that Claude Tag runs on its own. Claude Academy covers these three topics in a 10-minute tutorial, "Best practices for using Claude Tag," which you can pass along to the teams that are adopting it in Slack.